A skill usage figure fetched for a recent day can differ by a few percent when it is fetched again later, because the numbers may be revised over the days that follow. Asking for a day that is too recent produces an error, and that error states the latest day with data. Both behaviors belong to `GET /v1/organizations/analytics/skills`, the Claude API's beta Get Skill Usage endpoint for Claude Enterprise organizations (`read:analytics` scope), where data usually arrives 1 day behind, with variation from query to query.